A user who wants to log time, bill hours, record what they worked on, or rebuild a timesheet from the day's work has a matching skill in the Referent plugin for law firms on the Claude marketplace. Billable time is captured into Referent, and narratives ready for a client to read are written. The skill meant for these requests is `time-entry`.